# Worked Example: A `.env` Template for a Zoom Contact Center Web Embed

Suppose a developer is preparing a web embed of Zoom Contact Center that also calls Contact Center APIs. The contact-center skill of the Zoom plugin (`partner-built/zoom-plugin` in Anthropic's knowledge-work-plugins repository) supplies a reference list of standard keys for the `.env` file, which stores a project's environment variables. Written out as an empty template, the full list is:

```
ZOOM_CLIENT_ID=
ZOOM_CLIENT_SECRET=
ZOOM_REDIRECT_URI=
ZCC_CHAT_ENTRY_ID=
ZCC_VIDEO_ENTRY_ID=
ZCC_ZVA_ENTRY_ID=
ZCC_CAMPAIGN_API_KEY=
ZCC_WEB_API_KEY=
ZCC_SCHEDULED_CALLBACK_API_KEY=
```

For the embed itself, the developer looks at two of these lines. `ZCC_WEB_API_KEY` belongs to Web SDK/embed mode and is used to initialize the Contact Center embed on the client side. `ZCC_CAMPAIGN_API_KEY` belongs to campaign/web embed mode and provides campaign authorization for the web embed. One admin path yields both: Contact Center Admin -> Campaign Management -> Web and In-App -> Embed Web Tag.

The template has no line for `ZOOM_ACCESS_TOKEN`. The skill treats that token as a runtime-only value, separate from the standard keys, and puts contact/session IDs issued by Contact Center runtime APIs in the same class.

Once filled in, this project's configuration holds OAuth credentials next to flow/campaign keys, a combination that the skill says often occurs in Contact Center implementations. The skill warns that OAuth secrets and campaign keys should stay out of client-side source control, so the developer does not commit the values of `ZOOM_CLIENT_SECRET` or `ZCC_CAMPAIGN_API_KEY` there.